Dispatchers at a bicycle courier firm are happy with their Claude API routing assistant nearly all day. Their complaint is the occasional job that hangs far longer than the rest. A developer is ready to apply a general speed-up to every request.

When the complaint is slow outliers, the first step is to find out why the slow tasks are slow. The typical wait and the slow tail, meaning the few slowest tasks, respond to different levers, so a change aimed at the ordinary job may leave the hanging ones as they were.

The developer can begin without spending anything. Roll up the per-call timestamps and `usage` objects per task, pull out the slowest jobs, and read the agent loop for what happens between calls. If those jobs are the first request after a quiet spell, that suggests different remedies than slow tools would.